**Redirecting an agent from production to staging (Python)**

To stop a waiting tool call in Claude Managed Agents, a beta product, and tell the agent what to do instead, deny the call and attach a message:

```python
client.beta.sessions.events.send(
    "sesn_011CZkZAtmR3yMPDzynEDxu7",
    events=[{
        "type": "user.tool_confirmation",
        "tool_use_id": "sevt_011CZkZcNqT9bT4Xuw6Zr3Mo",
        "result": "deny",
        "deny_message": "Do not create issues in the production project. Use the staging project.",
    }],
)
```

The first argument is the session ID, and `tool_use_id` is the ID of the tool-use event. Approval has the same shape with `"result": "allow"` and no `deny_message`. Both answers go through the Python SDK method `client.beta.sessions.events.send`.